**`left the stack, never drawn` in the Claude Code debug log**

A debug log line ending `left the stack, never drawn` records a mod's toast that ran out of time before Claude Code drew it. This applies to fullscreen rendering, where no more than three toasts are drawn at a time. If your mod calls `$.ui.toast` several times at once, merge the messages into one toast. Starting a session with `claude --debug` produces the log.